Old survey maps in a local-history archive carry village names in very small lettering. The archive's cataloging tool cuts every scan into tiles before sending it to Claude, because the earlier model it used had a maximum image resolution of 1,568 pixels on the long edge.

High-resolution image input on Claude Opus 4.7 reduces the need for such tiling. With its release on April 16, 2026, Claude Opus 4.7 raised the maximum image resolution from 1,568 to 2,576 pixels on the long edge, improving performance on document analysis as well as computer use and screenshot understanding.

Nothing has to be switched on: the support is automatic, and no beta header is required. The archive does need to revisit its token estimates, since images might use up to approximately 3x more image tokens on Claude Opus 4.7 than on prior models.